A product analyst spots a traffic spike in Grafana and wants a colleague to open the dashboard on exactly those hours, without pasting an enormous link into chat. The grafana-api skill's reference in `anthropics/claude-tag-plugins` lists `POST /api/short-urls`, which is useful for sharing a dashboard with a specific time range pinned. The body holds the path only, with no host:

```json
{"path": "d/abc/my-dash?from=...&to=..."}
```

The response contains `uid` and `url`. A second way to share is a snapshot: `POST /api/snapshots` creates one from a dashboard JSON and returns a share key. Its body is `{"dashboard":{...},"expires":<s>,"external":bool}`, with `expires` in seconds. The analyst can later fetch or delete that snapshot with `GET/DELETE /api/snapshots/{key}`.